The head of operations at an online retailer is planning for the holiday season. The company's shopping assistant runs on the Claude API, and he wants an arrangement sized to the business, with capacity committed to it. He has assigned a developer to hunt for the right settings page.

For custom rate limits or committed capacity on the Claude API, the step to take is to contact Anthropic's sales team. This differs from the route for ordinary increases, where a customer already using at least 50% of current limits requests higher ones in the Claude Console. A deposit or purchase is no substitute, because usage tiers are assigned automatically and payment does not move a customer up. His next move is to get in touch with sales and describe what the retailer needs.